**I rebuild each assistant turn from just its `text` and `tool_use` blocks before appending it. Fine for Claude's async tools?**

Don't rebuild it. A response on the Claude Messages API can also have thinking blocks, and a turn assembled from selected block types drops them. In an async tool loop, where slow calls get a `running` result and the conversation continues over several requests, add each response's whole `content` to `messages`.

The sample Python async tool loop stores responses this way, even though it doesn't set the `thinking` parameter. Storing and displaying are separate matters in that program: it keeps the complete `content` in `messages` but prints only the `text` blocks.